`client.Beta.Agents.Update` in the Go SDK (beta namespace) returns two values: the updated Claude Managed Agents agent and an error. After the error check, the agent's `Version` field gives the number of the version that the change created. That field is an integer, so it prints with the `%d` verb.

```go
updatedAgent, err := client.Beta.Agents.Update(ctx, agent.ID, anthropic.BetaAgentUpdateParams{
    Version: anthropic.Int(agent.Version),
    System:  anthropic.String("You are a helpful coding agent. Always write tests."),
})
if err != nil {
    panic(err)
}
fmt.Printf("New version: %d\n", updatedAgent.Version)
```